Signing in to Apollo.io from Claude Code or Cowork happens in the browser and follows plugin installation. Running `/mcp` lets the user pick the **Apollo** server and click **Authenticate**, and finishing the Apollo.io login makes every command available. This flow uses OAuth, which is supported by the Apollo MCP Server behind the Apollo plugin.